Session-only plugins, such as one loaded with the `--plugin-dir` flag, are exempt from `allowManagedPermissionRulesOnly` for their `allowed-tools` field in Claude Code v2.1.284 or later. That field is where a plugin's skills and commands pre-approve tools. The exemption doesn't extend to the Claude Desktop and `anthropic-skills` cases. An administrator who doesn't want plugins loaded through `--plugin-dir` can block the flag by turning on the `disableSideloadFlags` setting.